# Worked example: one provided MCP server and an empty allowlist in Claude Code

An administrator wants every Claude Code user to have the company search server and wants to stop user-configured MCP servers from loading. She writes this in `managed-settings.json`:

```json
{
  "managedMcpServers": {
    "search": {
      "type": "http",
      "url": "https://search.example.com/mcp"
    }
  },
  "allowedMcpServers": [],
  "allowManagedMcpServersOnly": true
}
```

**The location.** `managedMcpServers` (Claude Code v2.1.259 or later) provides remote servers to all users, and it counts only in an admin source such as a managed settings file or server-managed settings. Had she put it in user, project, or local settings, or in the HKCU registry on Windows, Claude Code would have ignored it.

**The empty array.** An `allowedMcpServers` value of `[]` allows no servers except those that skip the allowlist check. Provided servers skip that check, so `search` loads. Omitting the key would have blocked nothing, and a populated list would have admitted only matching servers plus the ones that skip the check.

**The lock.** Pairing the list with `allowManagedMcpServersOnly: true` in a managed source makes it authoritative. Without the lock, a user could add entries in `~/.claude/settings.json` or any other settings file.

**A later edit.** She changes the `search` URL, and open interactive sessions reconnect with the new definition. A second server that she adds connects when the updated settings arrive, without a restart. When she removes it again, interactive sessions disconnect it after reading the change, while a `-p` run in progress keeps it until finishing.

**A remaining gap.** Colleagues in the Claude Desktop app don't get `search` in Cowork sessions, or in the Code tab on a third-party deployment, because Claude Code doesn't read the key there.